A director of engineering at a logistics firm has a planning offsite coming up and wants a published forecast of how AI will change software work over the year, something she can hand to her team leads. One such forecast is Anthropic's 2026 Agentic Coding Trends Report. Anthropic introduced it on January 21, 2026, in an article titled "Eight trends defining how software gets built in 2026." Agentic coding means software development in which AI agents write code and carry out tasks such as testing and debugging. The report identified eight trends that Anthropic predicted would define agentic coding in 2026, drawn from its analysis of patterns emerging across the industry. She should present the eight trends as Anthropic's predictions for the year rather than as measured outcomes.